# Design note: where three Claude Code configuration messages appear

A wrapper that monitors Claude Code has to look in different places for different messages. This note covers three of them.

| Run mode | "200K limit isn't enforced" warning | `[claude-code:unrecognized_model]` line |
| :- | :- | :- |
| Non-interactive, text output | stderr | stderr |
| Non-interactive, `--output-format json` or `stream-json` | debug log | stderr |
| Interactive session | debug log | debug log |
| Background session | debug log | debug log |

The first message says that `CLAUDE_CODE_DISABLE_1M_CONTEXT` is set but the session can grow past 200K. The second reports a request for a model ID that this version doesn't recognize. They differ in the second row: a `-p` run puts the unrecognized-model line on stderr whatever the output format, and stdout needs no filtering. Running with `--debug` captures the debug log at `~/.claude/debug/<session-id>.txt`. Before v2.1.305, an interactive session printed the 200K warning on stderr at startup.

**Parsing the model line.** A wrapper should match the `[claude-code:unrecognized_model]` prefix. One space follows, then a JSON object on a single line. It always contains `model`, the configured string, and `query_source`, the request path, which is `sdk` for the main conversation of a `-p` run and starts with `agent:` for a subagent. Unknown fields should be ignored, as later versions can add some.

**The third message.** `API Error: ANTHROPIC_FOUNDRY_RESOURCE must be a Foundry resource name` is shown in place of Claude's reply and not at startup. It means the Microsoft Foundry variable holds a URL or host name, which Claude Code refused before sending a request. Setting it to the resource name alone and restarting fixes it.